# Briefing: What the Browser Side of the Zoom Meeting SDK for Web Involves

**Basis.** This briefing draws on the Meeting SDK web reference in the Zoom plugin, a partner-built Claude plugin in the anthropics/knowledge-work-plugins repository. The SDK embeds Zoom meetings in web applications.

**What must be in hand.** A team needs Meeting SDK credentials from the Zoom Marketplace (marketplace.zoom.us, which requires sign-in) and an SDK Key and Secret. The browser has to be a modern one, and four are named: Chrome, Firefox, Safari and Edge.

**What the browser carries.** Meetings use WebRTC for real-time communication, with optimizations for 720p/1080p HD video, low-latency audio and adaptive bitrate. The codecs are H.264 for video, VP8 as its fallback, and Opus for audio.

**How compatibility is checked.** The SDK client has a `checkSystemRequirements()` method whose result answers separately for video, audio and screen share:

```javascript
const compatibility = client.checkSystemRequirements();
console.log('Video supported:', compatibility.video);
console.log('Audio supported:', compatibility.audio);
console.log('Screen share supported:', compatibility.screen);
```

**What a CDN page loads.** For Client View, the full-page Zoom experience, the CDN example uses six script tags, all beneath `https://source.zoom.us/3.1.6/`. The first five are vendor libraries in `lib/vendor/`, in this order:

1. `react.min.js`
2. `react-dom.min.js`
3. `redux.min.js`
4. `redux-thunk.min.js`
5. `lodash.min.js`

The sixth tag loads the SDK itself, `zoom-meeting-3.1.6.min.js`, after those libraries and directly from the version path rather than from `lib/vendor/`.